# Decision Guide: Automatic Tier Increases or a Custom Rate Limit on the Claude API?

A Claude API organization that wants different limits has two routes. One is the usage tier, a level from Tier 1 to Tier 4 that rises by itself as the organization hits certain thresholds through its API use. The other is a conversation with Anthropic's Sales team about custom rate limits. The table matches common situations to a route.

| Your situation | What to do | Why |
|---|---|---|
| You are getting 429 errors and fear the rate limit is too low | Check the organization's tier at Settings > Limits | The tier sets the rate limit and goes up automatically as thresholds are reached |
| You are below Tier 4 and want to advance | Keep using the API | Advancement from Tier 1 to Tier 4 is automatic once the thresholds are met |
| You want a higher monthly spend limit and are below Tier 4 | Progress through the tiers | The tier determines the monthly spend limit too, and that limit increases as you move up |
| You want a custom rate limit | Contact Anthropic's Sales team | Sales is the contact for custom rate limits |

**An example**

A team sees 429 errors, opens Settings > Limits and finds that its organization is in Tier 2. Tier 3 and Tier 4 still lie ahead, and reaching them takes no application, only meeting the thresholds. As the tier changes, the rate limit follows it and the monthly spend limit goes up. If the team decides that it wants a custom rate limit rather than the one its tier provides, its next step is to get in touch with Sales.